**Q: To keep Claude focused, I rebuild the `tools` array each turn with only the relevant tools. Why would that affect thinking from earlier turns?**

Because `tools` comes before all of the thinking in the conversation. On Claude models with preserved thinking, such as Claude Opus 5.6 or Claude Mythos 5.1, adding, changing, or removing an entry there invalidates the thinking already produced. The request then fails the prefix check and can get a 400 error from the Claude API. The bar is low: rewording a single sentence in one tool's description does it. Deferred tools are the exception.

Send an identical `tools` on every request. To vary what's available, append a system message with a `tool_addition` or `tool_removal` block and the beta header for your case.